A Java developer at a hotel group creates sessions for a housekeeping-planning agent on the group's own servers. She is drafting a startup script that fetches the agent's notes, plus instructions saying where they landed.

Neither is needed with Claude Managed Agents (beta). When a self-hosted worker (`ant` CLI 1.33.0 or later, or `EnvironmentWorker` from the Python, TypeScript or Go SDK) claims a work item whose session has memory stores attached, it downloads each store to its `mount_path`. Java and PHP call this `mountPath`; C# and Go call it `MountPath`.

The location matches cloud sessions: a store named "User Preferences" appears at `/mnt/memory/user-preferences/`. The session's system prompt describes that directory to the agent, which handles memories with the file tools it already uses in its working directory.